**Q: I assumed I could drop the policy helper's timeout and refresh interval into our repo's `.claude/settings.json` so the whole team gets them. Is that the right place?**

It isn't. The policy helper is an executable that computes Claude Code's managed settings, and its three keys, `policyHelper.path`, `policyHelper.timeoutMs` and `policyHelper.refreshIntervalMs`, all have Managed scope. That scope covers settings your organization deploys, as opposed to the user, project or local settings files.

Claude Code reads the three keys from wherever it reads `policyHelper` itself, which is one of three sources: the macOS plist, the Windows HKLM registry, or the managed settings file. Put the path, timeout and interval together in the `policyHelper` object in that source.